Tomás runs the monitoring for an online shop's assistant. His traces stop at the point where the assistant calls a tool on a Model Context Protocol (MCP) server, and he has been considering an extra tool argument to carry the trace identifier across.

MCP already has a documented place for this. Proposal SEP-414 (created 2025-04-25, status Final) records the conventions for propagating OpenTelemetry (OTel) trace context in MCP: the `_meta` field is the carrier for W3C Trace Context keys. This follows what the OTel semantic conventions for MCP specify, and the C# SDK and other implementations were already doing it.

Tomás can leave the tool's arguments alone and put the W3C `traceparent` key in `_meta`. Since SEP-414 is a historical record, the current MCP specification holds the authoritative requirements.